Reflect, the monthly recap of a person's time with Claude, was announced on July 9, 2026, as a beta for four plans: Free, Pro, Max, and Ultra. According to the Claude changelog, it is offered on the web and in Claude Desktop. One further condition applies, which is that memory has to be turned on.